Choosing a web search tool class in the Anthropic C# SDK depends on the model and on where it runs. A model older than Claude 4.6 calls for `WebSearchTool20250305()`, and so do Vertex and any Foundry deployment hosted on Azure. Outside those cases, Claude 4.6 and later models (Fable and Mythos among them) can use the variant with dynamic filtering, written `new ToolUnion(new WebSearchTool20260318())`. Web search is a non-beta feature.